The Compliance API's Delete project call, used by Claude Enterprise organizations on a project in the new projects experience, leaves two kinds of session output untouched. Artifacts that the project's sessions published remain after the delete. Files that those sessions left on users' computers or on self-hosted runners remain as well. The call removes the project, but it does not clean up these outputs.